Plugin-dev's skill-development skill points authors of Claude Code plugin skills to the toolkit's other skills as templates. It recommends hook-development for progressive disclosure and utilities, agent-development for AI-assisted creation and references, and mcp-integration for comprehensive references. It also cites plugin-settings for real-world examples, command-development for clear critical concepts, and plugin-structure for good organization.